Priya writes Node.js services for a living, and she pasted a helper from one of them into her first Claude Code mod. The helper loads Node's file module and waits with `setTimeout`. Neither exists there.

A mod's hooks module has no Node.js APIs, no timer globals such as `setTimeout`, and no file or network access of its own. Files, processes, and the network are reached through the mods API, which every hook receives as its first argument, `$`. Priya rewrites her file code with `$.fs`, her commands with `$.process`, and her requests with `$.http`. These calls run with the same permissions as the user running Claude Code.

The rest of her helper can stay as it is, because standard JavaScript and web APIs remain available, among them `URL`, `TextEncoder`, `AbortController`, and `crypto.subtle`.